While drafting a review of a simulated outage, a technical writer notices something awkward. An older incident report had recommended a fix, and that fix would have stopped this failure from happening. She isn't sure whether to mention it or keep the new document focused on the latest events.

The fictional e-commerce team in Anthropic's "Ship Your First Managed Agent" workshop sample has a rule for this case in `memory-seed/postmortem-conventions.md`, its list of conventions for postmortems: "If a follow-up from an earlier postmortem would have prevented this one, say so and link the earlier incident." The rule asks two things of her. She states plainly that the earlier follow-up would have prevented the current incident, and she adds a link to the earlier incident. It applies only when that condition holds.